**Where are the per-question scores? I can't find evaluation_results_one.csv.**

Running the baseline evaluation from the Claude Cookbook RAG guide, Python.

**Answer:** Look for `evaluation/csvs/evaluation_results_detailed.csv`. The notebook's printed message mentions `evaluation_results_one.csv`, but the code in the "Retrieval augmented generation" guide (July 2, 2024) writes to the other name:

```python
df = pd.DataFrame(
    {
        "question": [item["question"] for item in eval_data],
        "retrieval_precision": precisions,
        "retrieval_recall": recalls,
        "retrieval_mrr": mrrs,
        "e2e_correct": e2e_results,
    }
)
df.to_csv("evaluation/csvs/evaluation_results_detailed.csv", index=False)
```

Each row of this pandas DataFrame is one evaluation question. The three retrieval columns hold that question's precision, recall and mean reciprocal rank (MRR) value, and `e2e_correct` records whether the Claude judge accepted the generated answer. Because of `index=False`, the file has only these five columns.